**Hosting versus using a Claude Code plugin marketplace**

A Claude Code plugin marketplace is a curated collection in which developers discover and install plugins, the packages of slash commands, subagents, MCP (Model Context Protocol) servers, and hooks that customize Claude Code. Anyone may build and host plugins or create a marketplace. A developer can take part as a host or as a user, and the two roles have different requirements.

| | Hosting a marketplace | Using a marketplace |
|---|---|---|
| Role | Offers plugins for other developers to discover | Finds and installs plugins |
| What it takes | A git repository, GitHub repository, or URL | The command `/plugin marketplace add user-or-org/repo-name` |
| Key piece | A properly formatted `.claude-plugin/marketplace.json` file | The `/plugin` menu, for browsing and installing |

According to Anthropic, the location and the JSON file are all that a host needs. A user adds the marketplace first and then picks plugins from the menu.

Anthropic names three purposes that marketplaces serve: sharing plugins with the community, distributing approved plugins across an organization, and building on existing solutions to common development challenges.

Two engineers on the hosting side were highlighted in Anthropic's announcement of October 9, 2025. Dan Ávila's marketplace offered plugins covering DevOps automation, documentation generation, project management, and testing suites. Seth Hobson had curated more than 80 specialized sub-agents in his GitHub repository, giving developers instant access to them via plugins.